**Q: I moved our big policy manual out of the system prompt and behind a lookup tool. The prompt is much smaller now, so the Claude API bill must go down, right?**

Not necessarily. This technique, progressive disclosure, lets the model fetch context on demand, but a smaller prefix is not automatically a cheaper task. The model may now spend extra discovery turns retrieving material it used to read inline, and those turns are billed too. On Anthropic's cookbook workload, wrapping the manual in a tool only matched the cost of the configuration that used explicit prompt-cache breakpoints, and it gave back accuracy. Run your eval before and after the change, compare cost per completed task along with accuracy, and keep the tool only if the results support it.